**No steps written for the team's deployment tool**

A bike-sharing service deploys its Claude Enterprise MCP tunnel to Kubernetes with Kustomize, giving Claude access to a fleet-status MCP server. Partway through a maintenance task, the engineer finds steps for Helm but none labeled for his tool, and he starts drafting his own sequence.

A default rule already covers this gap. Installs managed with Argo CD or with `kubectl apply`, which includes Kustomize, follow the Helm instructions wherever their tool has none of its own. The rule applies unless a step says otherwise.

Where the tool does have its own steps, he uses those. Deploying a change is one such case: a `kubectl apply` or Kustomize install edits `values.yaml`, renders the chart with `helm template` and deploys the output, while an Argo CD install edits the Application and starts a manual sync.